**Q: One of my MCP servers exposes loads of tools. Do I really have to write a Claude Code permission rule for every single one?**

No. Claude Code 2.0.70 (December 15, 2025) added a wildcard syntax for MCP (Model Context Protocol) tool permissions that covers all tools from one server:

```
mcp__server__*
```

Here `server` stands for the MCP server's name, and the separators are double underscores. The wildcard was added for both directions: it can allow all tools from a server or deny all of them. Because one rule applies to every tool on that server, use it when you want the same decision for the whole set.